Lumonic is a plugin in the Claude marketplace whose listing describes it with the line "Analyze portfolio data and reporting in Claude." It connects Claude to portfolio monitoring and reporting data that is permission-aware. In practice this sets a boundary on the plugin: Claude can only access the Lumonic workspaces and data available to the authenticated user, meaning the person who is signed in.